A site reliability engineer already gathers logs and metrics from company services in one OpenTelemetry collector. He wants Claude Desktop in the same dashboards, including the coding work that developers do on remote machines.

In Claude Desktop on 3P (third-party deployments), the managed configuration key `otlpEndpoint` ("OTLP endpoint") sets where OpenTelemetry logs and metrics are sent. It is a string, available since version 1.2581.0. He sets it to the collector's address; leaving it blank disables the export.

Code sessions on an SSH host or in WSL send to this collector too, though an SSH host must be able to reach the address. Telemetry from these sessions includes `process.owner`, the OS login name on the computer that runs the app. It also includes `enduser.id` unless `endUserAttribution` is off.